The floor cost of delegation in a Managed Agents multiagent team comes from the fixed setup overhead that every worker thread pays. A brief is the task message an orchestrator sends to a worker, and more briefs mean paying that overhead more often. The Claude Cookbook authors found that cutting the same work into more, narrower briefs raised their bill instead of lowering it. Brief granularity therefore has an optimum.